Rosa runs a small landscaping business and is tired of logging in to her accounting software and copying numbers into a spreadsheet whenever she has a money question. Her books are in FreshBooks.

The FreshBooks connector for Claude addresses this problem. It is listed in the Claude marketplace at claude.com/marketplace/plugins/freshbooks, where the page has an "Add to Claude" link. A connector links Claude to an outside account, in this case her FreshBooks account. With it, Rosa can ask Claude about her business finances in plain language, such as "How is my business doing?" The listing says the answers are pulled directly from the user's FreshBooks account, and it sums up the benefit as "Skip the spreadsheets and log-ins."